**How detailed are the entries in a table of contents for an Agent Skill's reference file? Bare headings, or something more?**

Anthropic's sample for an API reference file mixes the two. Some entries are plain titles, while others add a short parenthetical naming what is inside:

```markdown
# API Reference

## Contents
- Authentication and setup
- Core methods (create, read, update, delete)
- Advanced features (batch operations, webhooks)
- Error handling patterns
- Code examples
```

"Core methods" spells out its four operations, and "Advanced features" names batch operations and webhooks. The matching sections, such as `## Authentication and setup` and `## Core methods`, come after the list. Put a block like this at the top of any Skill reference file over 100 lines, so Claude sees the file's scope even on a partial read.